**Reasoning disappears partway through a chat: what to record first**

Suppose an agent on Claude Sonnet 5.5 loses earlier reasoning after several turns. Under preserved thinking, the Claude API requires that the system prompt, tools and messages preceding a replayed `thinking` block match what its `signature` recorded, so some edit to that history is the likely cause. Finding it takes an exact record of a few normal sessions, with no request skipped, send order intact, the transmitted JSON unchanged, and every returned `thinking` block and `signature` untouched. That record is the request-body capture.